**Q: I send five search results to the Claude API but only want citations for the two most important ones. I can just enable citations on those two, right?**

No, that request will fail. If some `search_result` blocks have citations enabled and others don't, the Claude API returns an error. Claude also cites a search result only if citations are enabled on it, so to get citations, give every block in the request the setting. In Python, each block looks like this:

```python
{
    "type": "search_result",
    "source": "help.example.com/refunds",
    "title": "When you get your refund",
    "content": [
        {"type": "text", "text": "Refunds arrive within 5 business days."}
    ],
    "citations": {"enabled": True},
}
```

Add `"citations": {"enabled": True}` to all five of your search results.